**Do agents defined by a dynamic workflow script get their own tools and permissions, or do they inherit them? Self-hosted Claude Managed Agents.**

They get the session agent's. In a workflow run (the background execution of a script that an agent wrote to start many agents, a beta feature), each started agent runs as a thread of the same session. An agent that the script defines has the tools, credentials and permission policies of the session's agent. The script is treated differently: it runs in the server's process, where an interpreter blocks it from credentials, the network, files, other programs, environment variables and other sessions. So judge what script-defined agents can reach by what you gave the session's agent, since the script's restrictions describe only the script.